**Ending the resend cycle by adopting the model that answered**

To return to small continue requests without waiting for your first-choice model, let the backup model own the conversation. On a Claude API message thread (beta) after server-side fallback, send the full conversation in a create request without `fallbacks`, and the API saves it immediately; later turns stay on that model. Review your parameters first, because the API might have run the fallback with different settings and might refuse ones you simply copy. The model name to send is the `model` in the response's `fallback_message` entry.